**Naming a family, an exact model, or the parent's model**

You can describe a Claude Code subagent's model in three ways, and all three go in the `model` field of its definition. To have it follow whoever started it, write `inherit`: that is the main conversation's model, or the spawning subagent's model when one subagent spawns another. To name an exact model, write a full ID that works with the `--model` flag, for instance `claude-sonnet-5` or `claude-opus-5-5`. For a short name, use one of the four aliases `haiku`, `sonnet`, `opus`, and `fable`.

```yaml
model: inherit
```